**Q: I made the GitLab token for Claude Tag this morning and closed the tab. I assumed I could view it again in settings when I got around to the connector. Also, what expiry should these have?**

That assumption is wrong: GitLab shows a personal access token only at creation. When you create one for Claude's GitLab account, store it right away somewhere you can retrieve it, since you need to paste it into the Claude Tag connector form. If you didn't save this morning's value, create another token and store that one. For the expiry, choose a date that matches your organization's token rotation policy.